A retailer's team has just saved its storage settings and wants to point its internal inventory-planning agent at the workspace immediately. The workspace is brand new, so they assume that everything already lands in their own bucket.

With Enterprise Frontier Safeguards (EFS, in beta) on Claude Platform on AWS, that assumption is unsafe until the bucket selection takes effect. Before then, Sealed Safety Data, meaning prompts, responses, and model reasoning encrypted in Anthropic's format, might go to Anthropic-managed storage. This can happen from a new workspace, and even in an organization with a Legacy Zero Data Retention (ZDR) arrangement.

The team should send only test requests with no sensitive data and watch the bucket for a new object under `slab/` or `safeguards-data/slab/`. Real traffic can start 10 minutes after the first one arrives. If another workspace already writes to that bucket, new objects prove nothing, so they ask their Anthropic account team first.